Compare two agents built on Claude Managed Agents. The first reads one person's email, so it acts for a specific user, and that user's token belongs in a vault. The second triages every new support ticket and represents no individual. For the second agent, the fitting way to access an OAuth-protected MCP server is under the agent's own identity, through a workload authorization grant (WAG). Organizations request access to this Claude API beta before using it.